# Troubleshooting Zoom Whiteboard MCP: Questions and Answers

These answers draw on the Whiteboard MCP reference in the Zoom plugin, a partner-built Claude plugin kept in the anthropics/knowledge-work-plugins GitHub repository. Whiteboard MCP is Zoom's Model Context Protocol (MCP) server for whiteboards, and S2S OAuth stands for Server-to-Server OAuth.

**My S2S app completed `tools/list`. Does that prove the Whiteboard tools work?**

No. The reference states that S2S OAuth is able to reach the Whiteboard MCP gateway and complete protocol discovery through `tools/list`. Running the Whiteboard read tools is a further step, and it has to be validated separately for your own app.

**What does a scope failure under S2S look like?**

When the S2S token does not carry the expected scopes, the error at runtime can take this shape:

```text
Invalid access token, does not contain scopes:[whiteboard:read:admin,whiteboard:read]
```

The reference presents this as one possible error shape, not as the only message that such a failure can produce.

**The call to `get_a_whiteboard` succeeded, but my code cannot find the whiteboard in the result. Why?**

Check whether the code expects a single object. According to the reference, `get_a_whiteboard` returned a list-style payload with the matched whiteboard inside it, rather than a payload that was obviously one object.

**How should I parse that result, then?**

Parse the shape that the live server actually delivers. The reference warns against treating the name of the tool as evidence that the response will be a unique object.